**Attribution in Claude Code analytics: whose usage a record describes**

Allocating Claude Code costs by team or project, and finding which teams and users gain the most value, both depend on tying usage to someone. The Claude Code Analytics API supports these tasks through a field named `actor`, which identifies the user or API key behind the activity.

An actor has one of two types, set by how the person authenticated. Those who use OAuth, the most common case, appear as `user_actor` with an `email_address`:

```json
"actor": {
  "type": "user_actor",
  "email_address": "developer@example.com"
}
```

Those who authenticate with an API key appear as `api_actor`, which carries `api_key_name`. A cost allocation therefore has to map both email addresses and key names to teams. It also has to add up an actor's records, because one actor can have several for the same day.

A second field, `customer_type`, holds either `api` or `subscription`. The word `subscription` invites a wrong conclusion. Under both values, the record describes usage authenticated against your Claude Console organization, so the field does not widen what the API reports.

Usage under a Claude subscription plan lies outside that boundary. If a developer signs in to Claude Code with Pro, Max, Team or Enterprise, the activity is attributed to the developer's claude.ai organization and the Claude Code Analytics API does not return it. An adoption report built on this API alone would show nothing for that sign-in, however much the developer used Claude Code, and a spending report would omit it too.